The `run` script (`run.py` / `run.ts`) of the Browser Toolset Quickstart in anthropics/claude-quickstarts uses only the Anthropic SDK's abstract browser toolset. Because of that, a driver other than the bundled Chrome DevTools Protocol example works the same way. A driver is the code that executes the model's browser calls, and the steps for any driver are four: build it, pass it in `tools`, loop over the tool runner, and close it when the loop ends.